Adaptive thinking, available on Claude 4.6 and later models and Claude Mythos Preview, lets Claude decide how much reasoning each request needs. With it on, higher effort levels and more complex queries both lead to more reasoning. An easier query can get a direct answer, although how often that happens depends on the model. Claude Fable 5.2 and Claude Mythos 5.2, for example, think before almost every reply at `high` effort and above.